**Troubleshooting: three problems when reading a Claude API stream**

These entries follow the reference answers in the evaluation set of the Claude Cookbook guide on retrieval augmented generation (RAG), published July 2, 2024. They describe Claude API streaming as of that date. Streaming means that the response arrives as a series of events instead of one complete reply.

**Symptom: JSON parsing fails partway through a tool call.**
A streamed tool use content block does not arrive whole. The Claude API sends it as partial JSON strings inside `content_block_delta` events, and one fragment is only a piece of the final JSON. Append each fragment to a buffer, and wait for the `content_block_stop` event before parsing. At that point the accumulated string is complete, and you can parse it with Pydantic or rely on the SDK helpers.

**Symptom: a handler written for Text Completions mishandles Messages streams.**
The two formats differ in structure. One Messages streaming response can hold several content blocks, and those blocks can be of different types, which makes it more complex than a Text Completions stream. A handler that assumes one continuous run of text does not fit that structure, so check which kind of block you are receiving before you decide how to process it.

**Symptom: an `overloaded_error` event appears in the stream.**
In a non-streaming context, this condition would normally correspond to HTTP status code 529. An application that makes both streaming and non-streaming calls can therefore treat the `overloaded_error` event and the 529 status as two forms of the same overload condition.